**Matching a user's question to stored chunks**

Finding the chunk that best fits a question means asking the vector database, "Which stored embedding is closest to this one?" To pose that request in a Claude RAG (retrieval-augmented generation) system, the question must first become numbers. It goes through the embedding model already used on the document chunks, not a different one, and the resulting vector is normalized to magnitude 1.0. That vector is the query embedding, and creating it is step four of the RAG pipeline.